**`safety_flagged` missing on a diagnosis record: treated as false?**

Never. The `daily-production-report` skill in Anthropic's Claude for Manufacturing plugin says "Never read a missing flag as false." It tells Claude to check `safety_flagged` on every record whose `source_system` is `breakdown_diagnosis` before the record goes anywhere, and there are three outcomes:

- **True:** the record leads the report, after the lockout lines and above both downtime rankings (by minutes and by frequency).
- **False:** the record joins the downtime log as an ordinary row.
- **Absent:** the record is blocked, which keeps it out of the rankings, the totals and the pricing until the flag is known.